Building on Claude Models on Google Cloud (Anthropic managed), a developer at a sheet-music marketplace wants organization events in a weekly engineering digest. Her first draft reuses a URL that includes the workspace and leaves a blank field for an Anthropic-issued key.

Both parts need changing. The events come from the Activity Feed of the Compliance API, and once the API is enabled, organizations of this type authenticate with Google Cloud credentials. They create neither a Compliance Access Key nor an Admin API key.

The address starts from the base URL without the workspace, with this path appended:

```
/v1/compliance/activities
```

She removes the workspace from the URL, adds the path, deletes the key field and sends the request with Google Cloud credentials.